A librarian's cataloguing script shows readable text for some links Claude fetched and a wall of random-looking characters for others. Tomás, who maintains it, had assumed everything would arrive as text.

The cause is the shape of the `document` block that the Claude Messages API places inside a successful `web_fetch_result` from the `web_fetch` tool. Its `source` comes in two forms. A PDF has `type: "base64"`, `media_type: "application/pdf"` and its `data`. Plain text has `type: "text"`, `media_type: "text/plain"` and its `data`. The block also carries a `title`, which can be null, and a `citations` configuration, also nullable, whose `enabled` flag defaults to false.

Tomás branches on the source type in Python, where `result` is the parsed `web_fetch_result`:

```python
import base64

doc = result["content"]
source = doc["source"]
if source["type"] == "base64":
    pdf_bytes = base64.b64decode(source["data"])
else:
    text = source["data"]
label = doc["title"] or result["url"]
```